An architect at a language-learning startup is laying out a mobile codebase that will handle video calls for years. Her worry is that a routine dependency upgrade will force edits across dozens of screens.

The risk is called API surface drift in the React Native Video SDK troubleshooting notes of the Zoom plugin, a partner-built plugin in the anthropics/knowledge-work-plugins repository. The notes warn that the React Native reference includes many helpers, enums and types that evolve over releases. They recommend two measures. The first is to pin versions, so the installed package changes only when the team chooses. The second is to keep app-level adapter boundaries around helper and event APIs, meaning a layer of the app's own code that sits between its screens and those APIs. With that layer in place, changes in a new release can be handled in the adapters.